An edit to earlier turns, as Claude Sonnet 5.6 defines it, includes changing the schema of a tool while a Messages API conversation is still running. This model returns errors for such edits by default. The rule matters during migration: removing nonstandard schema keywords from a strict tool is a schema change, so doing it partway through a conversation is an edit. When one can't be avoided, send the `thinking-binding-controls-2026-08-01` beta header and set `prefix_mismatch_behavior` to `"drop_block"` until that conversation ends. This setting is a stopgap, because dropping thinking blocks can raise output tokens.